A legal operations analyst has been told to find out which companies stand behind the document assistant his department wants to buy. He is unsure what to ask.

The `vendor-ai-review` skill in the claude-for-legal repository from Anthropic supplies the questions. To map the vendor's AI stack, meaning the layers of services beneath the product, it has Claude ask: "Walk me through the stack — what does [SaaS tool] use under the hood? Is it built on a cloud AI service? Does it call a model provider directly or through a gateway? Does it use a hosted knowledge base?"

The answers show whose terms apply. The skill then has Claude review terms at each layer, not just the top one, since every handoff between layers is a point where a commitment may fail to carry down. The analyst's job is to gather those answers.